**If a verifier tries several leaf versions, couldn't someone strip `user_profile_id` from an event and still pass?**

Not on a verifier that rebuilds a leaf version containing that field. In the Access Transparency transparency log (beta, Claude Compliance API), an optional field that is removed from, added to, or changed in the served event makes verification fail on such a verifier, whichever leaf the log holds.

Take removal. The log's `0x02` leaf includes `user_profile_id`, while the stripped event rebuilds to JSON without it, so neither candidate hash matches. Addition fails too: an event given the field is rebuilt only under `0x02` with that key, which matches no leaf written without it. The guarantee is tied to the condition above, so for `user_profile_id` your verifier needs to rebuild version `0x02`.